**`mail.host` must appear on the mail server's certificate**

`mail.host` names the mail server that a self-hosted Claude Managed Agents server uses for risk detection email. Its value has to be one of the names on that mail server's certificate. With any other value, the server log and the `check-mail` command show `the certificate is not valid for the configured host`. Look up the names that the certificate carries, set `mail.host` to one of them, and restart the server.